To prepare a machine for PHP code intelligence in Claude Code, a developer installs a language server globally, choosing between two package managers. A yarn user runs this:

```bash
yarn global add intelephense
```

Someone working with npm runs this instead:

```bash
npm install -g intelephense
```

Both commands install Intelephense, the PHP language server used by php-lsp, a Claude Code plugin in Anthropic's `claude-plugins-official` GitHub repository.